**No error event, no progress: where should I look first?**

My Claude Managed Agents session has a memory store attached and targets a self-hosted environment on a Mac mini. It stays idle, and I keep waiting for an error that never arrives.

**Answer:** Check whether that Mac was prepared with a writable `/mnt/memory`, because a missing setup is one cause of this symptom. The worker, your process that downloads memory stores into the sandbox, has to create a directory for each store under that path. When it can't, it fails the work item, and the session then stays idle with no error event.

```bash
ls -ld /mnt /mnt/memory
```

A prepared Mac shows `/mnt -> System/Volumes/Data/mnt` and lists the worker's user as owner of `/mnt/memory`. This feature is in beta on the Claude API.